# Style guide for authors of MCP servers that Claude will call

Your server's tools may be reached through the MCP connector, the beta feature that links the Claude Messages API to remote Model Context Protocol servers. These habits help callers using a model such as `claude-opus-5-6`.

**Describe each tool precisely.** When many tools are on offer, Claude chooses by name and description, and clear, specific descriptions make the choice more accurate. "Draws a bar chart of order counts for a date range" says more than "Handles data."

**Expect to be one server among several.** For callers with dozens of tools spread over several servers, it is worth suggesting `defer_loading` together with the Tool search tool, so that only relevant tools surface for a given query. The setting goes on the caller's toolset:

```json
{
  "type": "mcp_toolset",
  "mcp_server_name": "example-mcp",
  "default_config": {"defer_loading": true}
}
```

**Return images that are likely to be kept.** Callers get images only with the `mcp-client-2026-11-21` header, and even then the API can leave one out. Use JPEG, PNG, GIF or WebP, because other formats can be dropped. Animated and very small images are at risk as well, and so are results whose images are too large or too many. An image from a tool that reports an error is always left out.

**Know what callers receive.** A kept image appears in the `content` array of the `mcp_tool_result` block:

```json
{
  "type": "image",
  "source": {
    "type": "base64",
    "media_type": "image/png",
    "data": "iVBORw0KGgoAAAANSUhEUgAA..."
  }
}
```

Tell callers to locate the result block by `type` rather than position, as the response can begin with `mcp_tool_listing` blocks, which record a server's tool list.